**Decision guide: which organization-level API on Claude Platform answers your question?**

Several APIs sit alongside the Admin API's member, workspace and key management. Pick by the question you need answered.

**"How much are we using and spending?"** Call the Usage and Cost Analytics API, which is in beta. A similarly named Usage and Cost API also exists, and it is the legacy API for this data.

**"Are developers adopting Claude Code?"** The Claude Code Analytics API monitors Claude Code adoption and developer productivity.

**"What rate limits apply, and can we change a workspace's limit?"** Use the Rate Limits API. It reads the limits configured for the organization and for its workspaces, and it sets workspace rate limits. Note the asymmetry: reading covers both levels, while setting is for workspaces.

**"What activity took place in our organization?"** The Compliance API retrieves audit and activity data. Check your key type before building on it, because a Console Admin API key reaches just a portion of that API.

**"How do we hear about enforcement actions on our user profiles?"** Register an endpoint with organization webhooks. These deliver events about enforcement actions on your organization's user profiles.

As an example, a team building an internal dashboard with a cost panel, a Claude Code adoption panel and a limits panel would draw on three separate APIs: Usage and Cost Analytics for the first, Claude Code Analytics for the second, and Rate Limits for the third.